**With Otter, sales reps still have to copy call notes into the CRM by hand, right?**

No, Otter does that step itself. According to Anthropic's case study on the AI Meeting Assistant, Otter automatically analyzes sales calls according to established methodologies and syncs the resulting insights directly to CRMs (customer relationship management systems) such as Salesforce and HubSpot. The case study says this automation keeps revenue teams aligned without requiring manual documentation. Richard Tasker, Director of Product Management at Otter, called it "a huge time saver," and he also pointed to the value of having the CRM up to date with what is going on in a deal.